**Q: Our Zoom raw video capture on Windows keeps dropping frames because processing can't keep up. What are our options?**

The Zoom plugin's raw video capture guide for the Zoom Windows Meeting SDK, in Anthropic's knowledge-work-plugins repository, recommends four fixes for performance issues or dropped frames. Lower the resolution, which uses less CPU and bandwidth:

```cpp
videoHelper->setRawDataResolution(ZoomSDKResolution_360P);
```

Process frames in a separate thread. Use a frame queue or buffer to hold them. If processing is slow, skip frames and handle only every 2nd or 3rd one. For scale, the guide puts raw video at 30 fps at about 41 MB/sec for 720p and about 93 MB/sec for 1080p.